**Keeping `api.anthropic.com` open for Claude Code fast mode users on a gateway**

After pointing Claude Code at an LLM gateway with `ANTHROPIC_BASE_URL`, an administrator might remove `api.anthropic.com` from the proxy's allowlist. Leave it in place if developers use fast mode. One request bypasses the gateway entirely and heads for `api.anthropic.com`, passing through whichever HTTP proxy is configured. That request, on the occasions when Claude Code sends it, is the fast mode availability check.